**Multiple URLs and URL pattern in a Connectors Directory listing**

**Multiple URLs** is the Connectors Directory listing option that holds a fixed set of server URLs, and it is compatible with Claude's file transfers for connectors. A listing with one URL that every user connects to qualifies as well. **URL pattern** does not: with it, or with any setup where each customer enters their own URL, Claude doesn't transfer files. File transfers, which use an experimental MCP extension, are the uploads and downloads between Claude and a tool on the MCP server.